An M&A associate's last workbook came back from review with complaints about boxed-in cells, three typefaces and a chart nobody had asked for. He wants a fixed list of layout conventions.

The datapack-builder skill in Anthropic's Investment Banking plugin gives Claude one. It says always to apply:

- bold, left-aligned headers and right-aligned numbers
- 2-space indentation for sub-items
- a single underline above subtotals and a double underline below final totals
- frozen panes on row and column headers
- minimal borders, only where structurally needed
- a consistent font, typically Calibri or Arial 11pt

It says never to include borders around every cell, multiple fonts or font sizes, or excessive formatting or decoration. Charts are left out unless they are specifically requested. All three complaints about his workbook match items on this list of things to leave out.